**We echo our job ID in every late result. Doesn't that mark the content as ours, and therefore trusted?**

It doesn't. With async tools on the Claude API, a late result is the `tool_result` block that you send after first answering a custom tool call with `"status": "running"`. That block is tool output, and it stays tool output when it repeats the job ID, so handle it as untrusted.

The ID has a different purpose. With several calls running at once, repeating it in each late result can help Claude tell which call the output belongs to. Keep including it for that reason. The short reference that the API adds to each async call doesn't prove that a result is real either.